While registering her company's token endpoint with Claude Tag, identity engineer Farah fixes a typo, resubmits several times, and gets "Too many attempts in a short time." She wonders whether she has used up the connection checks her colleagues need, or whether some test against her server failed.

The message isn't about checks at all. In the **Connect an authorization server** dialog of Claude Tag's **Federated agent access**, "Too many attempts in a short time." is a general request limit. It is not the connection check, because registering a token endpoint never runs the check. The similar message "Too many checks in a short time." is the one that concerns the gateway connection check. Farah waits the time her message names and tries again.